Lowering effort is the first step for using less of a Claude usage limit. Effort is the setting in the model menu that signals how hard the chosen model should work, and reducing it changes cost while keeping the model's judgment and reasoning intact. Switching to a less capable model, for example from Opus to Sonnet, is a bigger change, because it alters both cost and capability.